A solo in-house attorney at a startup has never hooked up a legal database and wonders how she would know whether a memo's citations were actually looked up. The termination-review skill in Anthropic's employment-legal plugin (claude-for-legal repository) runs a research-connector pre-flight before emitting its memo. Claude is told to check whether Westlaw, CourtListener or any firm-configured research MCP is reachable for the session. If no connector returns results during the Step 3 jurisdiction research, or none is configured at run time, Claude records that in the **Sources:** line of the reviewer note. The skill's example entry begins `not connected — cites from training knowledge`. No standalone banner goes above the memo, so the attorney should look in the reviewer note. The per-citation `[model knowledge — verify]` tags remain inline.